The `SKILL.md` body, meaning the markdown instructions below the YAML frontmatter of an Agent Skill, should stay under 500 lines for optimal performance. When the body approaches that length, the author should split content into separate files. A PDF Skill, for example, can move form-filling instructions to `forms.md` and advanced material to `reference.md`, which Claude loads only when needed.